A student named Amara is designing her first GraphQL schema for a class project and has no idea which of Apollo's documentation pages covers her question. She would like her coding agent to locate the right guidance for her.

The tool for that job is Docs Search, identified as `ApolloDocsSearch`, one of three tools in Apollo GraphOS Tools. That product is a hosted MCP server, listed in the Claude marketplace as "GraphOS MCP Tools." Docs Search lets an agent query across Apollo's documentation and find relevant guides, examples and best practices. Its subject areas are GraphQL, GraphOS, schema design and deployment. Amara's schema question falls within that range, and so would a later question about deploying the project, so her agent can look across the documentation without her naming a page first.